**Two moments that fix which version receives delegated work**

Creation is the first point at which an agent in the Claude Managed Agents beta settles on the versions of the agents it lists. The second point is any later update to that same agent that carries the list in its request. An update that edits only the description, for example, leaves the referenced versions as they were. The list in question is `predefined_agents`, written `PredefinedAgents` in Go and C# and `predefinedAgents` in PHP and Java.